Support tickets were processed 20% faster in one customer's trial, which ran hundreds of real support use cases spanning replies and escalation requests through a new model. Compared with the Claude models the customer had in production, the new one also made fewer wrong decisions and closed out tickets sooner. The customer's testimonial on the Claude Platform page identifies that model as Claude Sonnet 5.5.